**Q: Curious what Claude Haiku 4.5 actually sees about its usage between tool calls. A percentage? A countdown?**

It sees token counts. Through context awareness, the Claude API sends an update after each tool call that gives tokens used out of the total, followed by tokens left:

```xml
<system_warning>Token usage: 35000/200000; 165000 remaining</system_warning>
```

In this example, 35,000 of 200,000 tokens are used and 165,000 remain. The update lets the model manage a long task against the space left instead of guessing. Only Claude Haiku 4.5 and Claude Sonnet 4.5 receive it, the API injects it automatically, and image tokens are included. Claude Sonnet 4.5 is retired on Anthropic-operated platforms; partner-operated platforms set their own schedules.